**`npx` and global npm on Windows**

`npx` is the Node.js tool that Claude Desktop uses to start a local Model Context Protocol (MCP) server, such as the Filesystem Server, whose configuration sets `"command": "npx"`. On Windows, it may continue to fail if npm has not been installed globally. When npm is already installed globally, `%APPDATA%\npm` exists on the system. If you do not find it, install npm globally:

```bash
npm install -g npm
```